A table in an initiation report that pulls from several data sources is attributed with a line like "Source: Company filings, FactSet, [Firm Name] estimates." In the ordinary case, a figure carries the standard wording "Source: Company data, [Firm Name] estimates." In both, [Firm Name] is a placeholder. The two forms are set out in the Equity Research Initiation Report Template, which belongs to the initiating-coverage skill in the equity-research plugin of Anthropic's anthropics/financial-services repository.